A sample config lands in front of a developer at a bicycle manufacturer, who wonders whether its outbound-traffic block is mandatory now that the company proxy is in play. For a Claude Enterprise MCP tunnel on Helm, `networkPolicy` belongs in the forward proxy values only when you use the chart's egress policy. Otherwise omit it. With the policy, `values.yaml` gains:

```yaml
networkPolicy:
  egress:
    enabled: true
    anthropic: {port: 3128, cidrs: [10.20.0.15/32]}
    mcpServers:
      - {labels: {app: docs-mcp}, namespace: docs, port: 8080}
      - {cidr: 10.0.12.7/32, port: 9000}
```

Under `anthropic`, enter the port and IP ranges of the forward proxy. Under `mcpServers`, swap in your own MCP servers, identified by labels and namespace or by `cidr`, each with a port. A default rule allows pods in the release's namespace, but the first `mcpServers` entry ends it. Servers sharing that namespace therefore need entries of their own.